**Q: Does `web_fetch` cost anything extra on self-hosted Claude Managed Agents? I figured reading a page was just part of the agent's normal turn.**

It does add cost. Every fetch adds a model request, and your inference provider bills you for that request. The count grows with the number of fetches, so an agent that performs ten fetches while researching a topic adds ten billed model requests. Account for this when you estimate spending for agents that read many pages. The charge comes from the inference provider, which is also the party that runs each search and fetch for your self-hosted server.